Trimming code fences off Claude's replies before unmarshaling has become a fragile step in a Go lead router for a cloud backup vendor. JSON outputs on Claude Platform make the reply follow a schema, and the Claude Go SDK can take a struct as that schema, a beta capability that runs through `client.Beta.Messages.New`.

```go
client := anthropic.NewClient()

var contact ContactInfo
_, err := client.Beta.Messages.New(context.Background(), anthropic.BetaMessageNewParams{
	Model:     anthropic.ModelClaudeOpus5_6,
	MaxTokens: 1024,
	Messages: []anthropic.BetaMessageParam{
		anthropic.NewBetaUserMessage(anthropic.NewBetaTextBlock("Extract the key information from this email: ...")),
	},
	OutputConfig: anthropic.BetaOutputConfigParam{
		Format: anthropic.BetaJSONOutputFormatParam{Schema: &contact},
	},
})
if err != nil {
	panic(err)
}
```

`ContactInfo` is the developer's own struct. The SDK generates a JSON schema from it, transforms the schema, and unmarshals the response from Claude Opus 5.6 into `contact`, so the returned message can be discarded with `_`. Code that must use the stable `client.Messages.New` passes a raw JSON schema instead.